**Recipe: Uniform Podcast Episode Summaries From Claude**

**Goal.** Every episode summary has the same fields in the same order.

**Technique.** Constrain Claude with an example. A sample of the finished output works better than abstract instructions about what a summary should contain.

**Steps.**

1. Open with the role and the task in one sentence. Anthropic's market-intelligence prompt does this with "As a Market Intelligence AI, your task is to analyze data about our competitors."
2. Mark the place for the input with a `{{DATA}}` placeholder inside `<data>` tags, so the prompt can be reused as a template.
3. Below the data, show a single specimen built around a stand-in. Anthropic's prompt uses a `<competitor>` block for "Rival Inc".
4. Finish by naming the real items and pointing back at the specimen, as Anthropic's prompt does when it asks for AcmeGiant and AcmeDataCo "using this format."

```text
As a Podcast Editorial AI, your task is to summarize our episodes. Here are the transcripts:
<data>
{{DATA}}
</data>

Output following this example format:

<episode>
  <title>Sample Episode</title>
  <synopsis>A 40-word summary.</synopsis>
  <topics>- Bullet points</topics>
</episode>

Now, summarize "Night Trains" and "The Salt Road" using this format.
```

**What to compare the result with.** Claude's reply in Anthropic's competitor example consisted of one block per named company, two in total, with no lead-in text. The tags and their order mirrored the sample, and each SWOT category (strengths, weaknesses, opportunities, threats) had three bullets. Check the podcast output in the same way, looking for two `<episode>` blocks whose tags match the specimen.

**Substitution.** If the summaries should be JSON that follows a schema, use structured outputs instead, unless you need more flexibility than a schema allows.